"SSM parameter /cdk-bootstrap/hnb659fds/version not found" is the error that stopped the first CDK deploy when the Long-Horizon Coding Agent demo was set up in a new AWS account. The remedy given in the demo's deployment notes, `LEARNINGS.md`, is to prepare that particular pairing of account and region ahead of the initial deploy. This step is the CDK bootstrap, run with the account number and target region filled in:

```bash
cdk bootstrap aws://<ACCOUNT_ID>/<REGION>
```